# Design note: what is retained when a request uses structured outputs or strict tools

**Scope.** This note covers two Claude Platform features. Structured outputs make Claude's reply match a JSON schema that the developer includes in the request. Strict tool use is turned on by setting `strict: true` on a tool.

**Zero data retention status.** Zero data retention (ZDR) eligibility for structured outputs is qualified, and restrictions apply to Covered Models. Under these terms each part of a request is handled as follows:

| Item | Handling |
|---|---|
| Prompts | Not stored |
| Claude's outputs | Not stored |
| JSON schema | Cached for up to 24 hours since last use |

The 24-hour limit is measured from the most recent use of the schema, not from the first time that it was sent.

**Strict tools.** Tools marked `strict: true` run through the same grammar pipeline as structured outputs. For that reason the table above applies to them as well: the schema is the only thing cached, for the same period, while prompts and outputs are not stored.

**Mapping to an invoice extractor.** An extraction request already separates its content along the same line. The invoice text travels in the user message, after a short instruction like "Extract invoice data from: ...", and is therefore part of the prompt. The field definitions, such as `invoice_number`, `customer_name` and `total_amount`, travel in the schema. Under the qualified ZDR terms, the field definitions are what gets cached, and neither the invoice text nor the values that Claude extracts from it are stored.